**Nineteen models, two APIs, one control**

Nineteen models on the Claude API let a developer choose how many tokens go into a response. Seven are Claude Opus versions (4.5, 4.6, 4.7, 4.8, 5, 5.5, 5.6) and four are Claude Sonnet versions (4.6, 5, 5.5, 5.6). Claude Mythos contributes four (Mythos Preview, 5, 5.1, 5.2), Claude Fable three (5, 5.1, 5.2) and Claude Haiku one (5.5). Every one of them offers the choice through both the Messages API and Managed Agents, by way of the `effort` parameter.